# Design note: choosing a region for Claude Code on Google Cloud's Agent Platform

**Context.** A team runs Claude Code on Claude Models on Google Cloud (Google managed), part of Agent Platform, formerly Vertex AI. Claude Code asks for a region, and the team must choose among a specific region, a multi-region location and `global`.

**Constraint.** Model availability differs by location. Certain Claude models are offered only on `global` or on multi-region locations such as `eu` and `us`, and not in specific regions. A model enabled in the project can therefore still be missing from the location that Claude Code points at.

**Failure modes to plan for.**

- A "model not found" 404 error calls for two checks: that the model is enabled in Model Garden (the Google Cloud console area with one card per model), and that it is available in the location that was specified.
- A 429 error on a regional endpoint calls for confirming that the region supports both the primary model and the small, fast model. Switching to `global` is worth considering for better availability.

**Decision.** The team uses `global`. This choice has its own condition: in Model Garden, under "Supported features", each model the team uses must support global endpoints.

**Changing course later.** The `/setup-vertex` command reopens the Google Vertex AI wizard in Claude Code, where the region can be changed along with the project, credentials and model pins. After any change of region, the person making it verifies that the team's models are available in the new location.